Colleagues browsing or searching the Organization tab of Claude's Projects section may come across a project you created and start their own chat in it, yet they can't read the chats you've had there. Those stay yours alone until you share them by hand. This mix of an organization-wide project and private conversations is how a public project behaves. It applies to classic projects on Team and Enterprise plans, provided admins haven't turned off public projects or project sharing.